To move Claude Code onto a different model partway through a task, you don't need to wait for Claude's current turn to finish. The change takes hold at the next request Claude Code makes within that same turn, provided you've confirmed the cache warning in cases where one is displayed. The command for this is `/model`, one of the commands Claude Code executes immediately instead of holding in the queue while Claude works.